**Leaving and expanding Claude Code's transcript viewer**

Pressing q, Ctrl+C or Escape gets you out of the transcript view in Claude Code. Ctrl+E switches showing all content on and off, but only under the classic renderer. In fullscreen rendering the viewer has no such toggle. For customization in `~/.claude/keybindings.json`, the exit keys map to `transcript:exit` and Ctrl+E maps to `transcript:toggleShowAll`, both in the `Transcript` context.